**Can I stop paging when a page comes back short?**

*I fetch local session messages from the Claude Compliance API and quit when a page has fewer than `limit` items. Some transcripts end up incomplete.*

That stopping rule is the likely cause. A page can finish early when the response hits its size limit, so a short page doesn't signal the end. Continue until `next_page` is `null`, passing each `next_page` value as the `page` parameter of the following request.

The other settings on this Claude Enterprise endpoint, `/v1/compliance/apps/sessions/local/{session_id}/messages`, are:

* `limit` defaults to 100 and accepts at most 1,000.
* Messages arrive oldest first unless you pass `order=desc`, which reverses them.

The size limit applies to the response itself, so the `next_page` check is needed whatever `limit` you choose.